**Timeline: federal deadlines in the legal-clinic plugin's Illinois bands file**

The Illinois plausibility-bands file in Claude for Law School Clinics, Anthropic's plugin in the claude-for-legal repository, measures every range from a triggering event. Each range is a plausibility window rather than a holding, and the rule cited in the Notes column exists so that a student can recompute the actual date. The file intends one row for each deadline type a clinic sees regularly. Arranged in case order, its federal rows give this sequence, citing the Federal Rules of Civil Procedure (FRCP) and Appellate Procedure (FRAP).

**Trigger: the complaint is filed.** Rule 4 service of process falls at 90 days under FRCP 4(m). The court may extend this period.

**Trigger: the defendant is served.** The answer under FRCP 12(a) is typically due in about 21 days. Where service is waived, the file gives 60 or 90 days, and it says to confirm by service method. A motion to dismiss or another Rule 12 motion under FRCP 12(b) may be filed in lieu of the answer, inside the same window.

**Trigger: judgment is entered.** A federal civil notice of appeal is due in about 30 days under FRAP 4(a)(1)(A). When the United States is a party, the figure is 60 days.

**A separate clock for immigration work.** The asylum one-year filing rule does not belong to this civil sequence. Its trigger is the person's most recent entry, and the file lists a range of about one year from that entry under 8 USC § 1158(a)(2)(B), with the note that exceptions exist.